**Q: What do I have to fill in for a tool spec in single-agent-loop-kit?**

The template at `skill/templates/tool_spec.md` in Anthropic's single-agent-loop-kit repository has eight fields under the tool's name, completed before the code is written:

1. What the user wants when the tool gets called.
2. The description the agent sees.
3. Inputs, in a table with Name, Type and Notes columns.
4. APIs the tool wraps, in call order.
5. Preconditions checked inside the tool, in a table pairing each check with the message returned when it fails.
6. Returns, meaning the raw data the agent needs.
7. Whether the tool changes something, answered yes or no.
8. Replaces, which names the subagent tools or prompt rules that the tool makes unnecessary.